**My cloud environment already has `limited` networking. Doing it again on the vault credential looks redundant. Skip it?**

Keep both, because Claude Managed Agents (beta) recommends `limited` networking in two places, each with its own host list.

On the environment, `networking.type` set to `limited` should name only the hosts that the agent needs. On each environment variable credential stored in a vault, the `networking` setting should be `limited` to the hosts that this particular key is for. Suppose the agent uses a help center and a shipping service: the environment lists both hosts, while the shipping key lists the shipping host alone.

While editing the credential, also set `injection_location` so that it is injected into request headers only. Environment variable credentials aren't available with self-hosted sandboxes.